`stop_reason: "tool_use"` can arrive from the Claude API together with a `server_tool_use` block that lacks a result block. This combination means that Claude called a server tool (one Anthropic executes, such as `web_search`) and a client tool (one the application executes) within the same group of parallel tool calls. The server tool has not run yet. The application runs its client tools and returns their `tool_result` blocks, and the API executes the pending server tool afterward. No `tool_result` is written for the server tool itself.